**I'm nervous about Claude pulling something from a coworker's own connected accounts and posting it straight into a Slack channel. Can a person check it first?**

On the Enterprise plan, yes. Claude Tag, the Claude app that works in Slack channels, can use a member's personal claude.ai connectors for that member's requests once the member allows it, and you can put a review step in front of the output. To enable it:

1. Open `claude.ai/admin-settings/claude-tag`.
2. Under **Claude's access**, select the **Personal connectors** tab.
3. Turn on **Require human review of every message that uses personal connectors**.

With that on, a member reviews each result before it is posted to the channel.